`project_file` and `project_doc` are the two kinds of project attachment in the Compliance API for Claude Enterprise, and they are retrieved differently. A `project_file` ID is passed to Download file content or Get file metadata, the same endpoints that serve IDs from a chat message's `files` array. A `project_doc` ID is passed to Get project document content, which returns plain text, or to Get project document metadata.